An empty Authentication events tab paired with a successful response from Claude tells you that the federated path was never taken. The workload was configured for Workload Identity Federation, for example with an Idira Secure Workload Access JWT-SVID (SPIFFE identity token), but the Anthropic SDK used a different credential and no exchange was recorded in the Claude Console. Retry after unsetting two environment variables: `ANTHROPIC_API_KEY` and `ANTHROPIC_AUTH_TOKEN`.